**Q: Enrollment link creation says not found, but I copied the user profile ID straight from our records. What else causes that?**

A: With a correct ID, a `404` when you create a zero data retention (ZDR) enrollment link on the Claude API points to two setup items. Confirm that an admin accepted the Platform Zero Data Retention terms, and confirm that the organization creating the link is set to **Customer use** in the Verification Portal. If both are in place, allow a little time, because access can take a few minutes to come through. An error that continues after that is one to raise with your account team.